Raj tracks his team's spending in a spreadsheet and spots that the cost shown in Claude Code just after launch doesn't match the prices his organization configured. He starts drafting a bug report.

The mismatch is by design. His organization sets `modelPricing` through server-managed settings, the policy that Owners on Team and Enterprise plans configure in the claude.ai console. Most cached settings apply immediately at startup, but a cached `modelPricing` value doesn't apply until the session's fetch confirms the payload. Until then, the cost figures in `/usage` and in the status line are at list price.

The fetch runs in the background, so Raj should record figures after it succeeds. If list prices persist, the fetch may be failing, since withheld values stay withheld until one succeeds. Server-managed settings need network access to `api.anthropic.com`.